**Restoring the request after a turn without system messages**

For a turn on Claude Opus 4.7, your code dropped the `role: "system"` messages and moved their instructions into the top-level system prompt. The next turn goes to a model that accepts such messages. Don't reuse the modified request as your base. Start again from the full stored history, system messages included, with the system prompt and tools as they originally were. Skipping this step can produce a 400 error, because earlier thinking blocks are tied to what preceded them and can fail the prefix check of preserved thinking.